A university's helpdesk lead counted the rows her script returned for one connector and told colleagues that twelve roles had access, which seemed far too many. The count was simply the number of roles in her Claude Enterprise organization. List Connector RBAC Roles (`GET /v1/organizations/connectors/{connector_id}/rbac_roles`) returns an entry for every RBAC (role-based access control) Role, including roles that do not grant the connector. To see which roles grant it, she reads each entry's `permission` field. Entries arrive in the same order that the List RBAC Roles endpoint uses, and an organization that has no RBAC Roles receives an empty list. The endpoint is part of the beta Connectors API and needs `anthropic-beta: ce-connectors-2026-09-16`. It is limited to Claude Enterprise organizations without HIPAA readiness enabled, and Claude Console organizations are excluded.